**File names the Files API accepts**

A file name on the Files API must pass two checks. Its length must be from 1 to 255 characters, and it must contain none of these: `<`, `>`, `:`, `"`, `|`, `?`, `*`, `\`, `/`, or Unicode characters 0–31. A name such as `summary-2025.pdf` passes both. Failing either check leads the Claude API to return a 400 invalid file name error.